An office manager at a small inn, Fatima, is formatting a welcome booklet and has settled on the warm autumn colors of the Golden Hour theme. What she does not yet know is which typefaces go with them, and she would rather not guess.

Golden Hour, defined in `skills/theme-factory/themes/golden-hour.md` within the theme-factory skill of Anthropic's anthropics/skills repository, specifies its typography directly. Headers are set in FreeSans Bold, and body text is set in FreeSans. Both come from the same FreeSans family, with the bold version reserved for headings.

For the booklet, Fatima applies FreeSans Bold to section titles like "Breakfast" and "Check-out," and uses plain FreeSans for the paragraphs underneath. That pairing is the theme's full typographic specification.